**Token usage dropped after enabling tool result clearing, so am I safe from image limits now?**

*Long-running computer use agent, lots of screenshots. Feels like I solved it.*

Only the token part is solved. In a computer use loop, tool result clearing reduces tokens and leaves thinking valid, which makes it useful. The screenshots it clears, however, continue to count toward the Claude API's limits on image count and request size.

To stay under those limits you still need to shorten the history itself. Use on-demand compaction (beta) on models with preserved thinking, where removing screenshots would invalidate later thinking. On other models, prune, meaning remove older screenshots from the messages you send.